Before each deployment of a pet-supply shop's email-sorting agent, a small check compares the configured model name against an allowed list. The shop has settled on the Sonnet and Haiku families, and the developer needs to know which names belong on that list.

For Claude Managed Agents, which is in beta under the header `managed-agents-2026-04-01`, six models from those two families are listed as supported:

```
claude-sonnet-5-6
claude-sonnet-5-5
claude-sonnet-5
claude-sonnet-4-6
claude-haiku-5-5
claude-haiku-4-5-20251001
```

That is four Sonnet models and two Haiku models, and `claude-haiku-4-5-20251001` is the only one with a date in its identifier. The check should read the model from the agent definition, since the model is set on the agent. That definition is the same whether tools run in an Anthropic-run cloud environment or in a self-hosted sandbox.